**Windows/WSL managed settings with a broken admin policy**

Managed settings on Windows and WSL changed in Claude Code 2.1.282, released September 24, 2026. The change concerned an admin policy, held in the HKLM registry hive or in `managed-settings.json`, that is present but invalid or unreadable. In that state the policy kept two user-writable locations from applying: the HKCU registry hive and WSL's `/etc/claude-code`.